A hot-air balloon operator wants its booking assistant to check conditions before suggesting a launch day. The Rust developer has the lookup function ready but would rather not type out nested JSON to tell Claude what arguments it takes.

With the Anthropic Rust SDK, in beta, the tool's input is defined as a Rust type. The `schemars` crate derives the JSON schema from that type and from its doc comments, so the `///` line also goes into the schema. `Tool::for_type` builds the tool, and `add_tool()` attaches it to the request:

```rust
// cargo add anthropic schemars serde --features anthropic/schemars,serde/derive
#[derive(serde::Deserialize, schemars::JsonSchema)]
struct GetWeather {
    /// The city to look up
    city: String,
}

let tool = Tool::for_type::<GetWeather>("get_weather").description("Get the weather in a city");
let question = MessageParam::user("What's the weather in Paris?");
let params = MessageCreateParams::builder()
    .model(Model::ClaudeOpus5_6)
    .max_tokens(1024)
    .add_tool(tool)
    .messages([question])
    .build();
```